A hotel group is adding another cluster so that Claude can keep reaching its reservations server. Setup on the new cluster fails because the tunnel has no space left for another certificate.

In MCP tunnels for Claude Enterprise, the setup log shows `maximum of 2 non-archived certificates`. The developer makes room for the new certificate authority (CA) in three steps:

1. With an Owner of the organization, revoke an unused certificate.
2. Run setup again. If the install whose setup failed was removed, add the cluster or the host again instead.
3. Test the tunnel with a tool call to confirm the fix.

The certificate has to be an unused one. Once a CA is revoked, requests fail immediately on any install that still uses it, and they keep failing until an Owner adds it again or the team replaces it.